A law school clinic that already manages its cases in Clio keeps that system when it adopts the legal-clinic plugin from Anthropic's claude-for-legal GitHub repository, because the plugin runs beside existing case management and is not a substitute for it. Whether Clio connects through MCP is left unresolved, with `.mcp.json` given as the place to look. Both points appear among the stated limits of the plugin's setup skill, cold-start-interview.